**Questions new contributors ask about anthropic-sdk-typescript**

The answers come from CLAUDE.md, the repository's guide for human and AI contributors.

*How closely should the TypeScript SDK follow the other SDKs?*
Closely on behavior: helper and option names, defaults, wire values, retry rules, credential precedence, and environment variables should match. Structure, naming style, and API shape come from the language at hand.

*Where is a difference from the other SDKs recorded?*
In the PR description. A code comment is the wrong place.

*What else gets called out in the PR?*
An unavoidable change that only `tsc` notices. It doesn't break a running program, yet it can fail a user's build, so the first choice is to avoid it.

*How is something deprecated?*
The name or option is marked `@deprecated` in its doc comment. Passing a deprecated option logs a deprecation message.

*Will the generator overwrite an example?*
No. Both `examples/` and `src/lib/` are hand-written, and the generator never touches them. By contrast, `src/client.ts` and files under `src/core/`, `src/internal/`, and `src/resources/` are among the generator's own files, with custom code mixed in.

*What counts as an example?*
A program that runs against a real backend using only the public API. Credentials and configuration come from the environment, and it carries no debug output or workarounds. A new public helper usually arrives with one.

*Where is the version number kept?*
In `package.json`, `src/version.ts`, and `.version-manifest.json`.